# What a connected device mirrors in Claude Code Remote Control

A Remote Control session runs on your own computer, while a phone or browser acts as a window into it through the Claude app or claude.ai/code. That window carries more than chat messages.

The conversation appears live, and its maintenance events appear with it. During compaction of the conversation, the device displays the progress and afterwards marks the place where the compaction happened. Running `/clear` resets the conversation on connected devices as well as in the terminal.

Background work is visible from the moment of connection. Subagents and workflows that the session already has running show up on the device, and stopping one there makes Claude Code stop that task on your machine.

Code changes appear in the device's diff pane, provided the session's directory is in a git repository. The branch determines how much the pane covers. A branch that split from the repository's default branch and has commits ahead of it shows everything changed since the split, with uncommitted edits included. In a repository that has a remote named `origin`, working on the default branch, or on a branch that isn't ahead of it, narrows the pane to uncommitted changes alone. A developer three commits into a feature branch therefore sees those commits' changes together with edits not yet committed.

The connection has one further use. With cross-session messaging, the same link that serves your phone or browser also carries messages between your own Claude Code sessions on different machines.